Repeated requests from Claude to reconnect QuickBooks are handled by disconnecting, pausing for a moment, and reconnecting a single time. A failure to sign in or connect starts with a different check: whether the Intuit account in use actually has access to the QuickBooks company. After confirming that, the user disconnects QuickBooks in Claude and sets up the connection again. Both procedures are troubleshooting steps for the Intuit QuickBooks plugin in Claude.